**Q: We have a project tag key that's been archived. My teammate says that means we can't fetch it by ID through the Claude API anymore. Is that true?**

No, an archived tag key can still be retrieved. The Claude API's beta Get Project Tag Key endpoint, part of the Apps section of the organization reference, retrieves a tag key whether it is archived or not:

```
GET /v1/organizations/apps/project_tag_keys/{project_tag_key_id}
```

Put the key's ID in place of `{project_tag_key_id}`. The request looks the same for an archived key as for one that isn't archived. This also means that getting a key back from this endpoint doesn't, on its own, show that the key is unarchived.